Hannah, a quality engineer, has a nagging sense that a cracked housing showed up last year too, and some of this batch has already reached the buyer.

Both worries are handled by the `ncr-writeup` skill in Anthropic's Claude for Manufacturing plugin. At the moment of writing a new nonconformance report (NCR), the skill has Claude search prior NCRs and CAPAs (corrective and preventive actions) in the Microsoft 365 quality document library, and report whether the earlier fix held. Separately, the skill works out containment, meaning where the suspect parts physically are. Where containment places parts at a customer, Claude drafts the escape notification automatically, against its contractual clock. It is a draft: in this plugin, nothing is applied, sent or written to a plant's systems without the user's say-so, so Hannah decides whether it goes out.